**The `DirectoryAdded` lifecycle hook event**

`DirectoryAdded` is a lifecycle hook event in the control protocol of the Claude Agent SDK for TypeScript. Version 0.3.219 added it. The event fires when a new working directory is registered mid-session, that is, while a session is already under way. A host that uses this hook event needs version 0.3.219 or later of the TypeScript SDK.